**I'm new to OAuth. My app is registered as a public client for signing in with Claude, so what credentials do I send, and am I limited to the basic request style?**

With signing in with Claude (beta), a public client skips the client assertion entirely. Out of all the client authentication parameters, `client_id` is the only one it sends.

Being public doesn't restrict how you start the authorization. You have both options: a standard authorization request, which carries its parameters in the query string, or a pushed authorization request, which carries them in a request body sent to `https://auth.claude.com/v1/oauth/par`. Either style is available to a public client that identifies itself with `client_id` alone.